# Who does what: the request, the SDK, and your code in memory tool integrations

Persistent memory for Claude is built from three layers. The memory tool, available on all Claude 4 and later models, has Claude request operations on files under `/memories`, and the application executes them.

The first layer is the declaration, shown here in Python:

```python
client = anthropic.Anthropic()

message = client.messages.create(
    model="claude-opus-5-6",
    max_tokens=2048,
    messages=[{"role": "user", "content": "Pick up the migration plan where we stopped."}],
    tools=[{"type": "memory_20250818", "name": "memory"}],
)
```

Nothing else configures the tool. The `name` is required to be `memory`, and an Anthropic-provided tool takes no developer-written input schema. No beta header is involved either.

The second layer is the tool-use loop: a reply ends with a `tool_use` block naming an operation, the application runs it, returns a `tool_result` block, and resends the conversation. Four SDKs handle this loop and the tool interface through memory helpers. These are `BetaAbstractMemoryTool` to subclass in Python and C#, `betaMemoryTool` in TypeScript, and `BetaMemoryToolHandler` to implement in Java. Their names reflect the beta namespace where the helpers and tool runner live, while the tool itself needs no beta header. Go and Ruby have no memory helper, so their examples run the loop directly. PHP passes a handler closure to its generic `BetaRunnableTool`.

The third layer is storage, which may be disk files, a database, cloud storage, or encrypted files. The Go, PHP, and Ruby examples use in-memory stores that dispatch on the `command` field of the block's `input`. Those stores skip path validation, so production code replaces them and adds it.